# Tutorial: answering a metadata call so that Claude's code can branch

This tutorial covers the application's side of a file-reading task on the Claude API with `claude-opus-5-6`. Programmatic tool calling lets the model's code invoke custom tools from a container, given code execution tool `code_execution_20260120` or later.

**Step 1. Know the script.** It fetches metadata, then chooses between two readers:

```python
path = "/tmp/example.txt"
file_info = json.loads(await get_file_info({"path": path}))
if file_info["size"] < 10000:
    content = await read_full_file({"path": path})
else:
    content = await read_file_summary({"path": path})
print(content)
```

**Step 2. Answer `get_file_info`.** The response pauses with a `tool_use` block, here `toolu_abc123`. Encode the structured data as a JSON string and send it in a `user` message that contains only `tool_result` blocks:

```json
{
  "role": "user",
  "content": [
    { "type": "tool_result", "tool_use_id": "toolu_abc123", "content": "{\"size\": 52000}" }
  ]
}
```

Include the paused response's `container` ID and the original `tools` array. The string goes to the running code, where `json.loads` parses it.

**Step 3. Answer the chosen reader.** A size of 52000 is not below 10000, so the next request is for `read_file_summary`. Reply with that block's `toolu_...` ID, never the `srvtoolu_...` ID of the code execution call.

**Step 4. Recognize the end.** When no tool calls remain and the code finishes, a `code_execution_tool_result` arrives. Its `tool_use_id` is the `srvtoolu_...` ID. Its `content` has `type` `code_execution_result`, the printed summary in `stdout`, and the fields `stderr`, `return_code` and a `content` array.